renewal-watcher, deal-debrief and playbook-monitor are the three scheduled agents in the commercial-legal plugin of Anthropic's Claude for Legal. renewal-watcher sweeps the renewal register weekly. deal-debrief, also weekly, surfaces signed agreements that contain deviations. playbook-monitor proposes playbook updates when a clause has drifted. Playbook update proposals that are pending get reviewed and approved with the command `/commercial-legal:review-proposals`.